Fact-checkers at a documentary studio paste in a script with dozens of claims, and one agent verifies them against source after source, in order. The wait is long because nothing overlaps.

Work that breaks into many pieces, like cross-checking many sources or reviewing hundreds of documents, is what dynamic workflows in Claude Managed Agents are for. Managed Agents is in beta under the `managed-agents-2026-04-01` header. The agent writes a program that runs many agents in phases, and the server executes it in the background as a workflow run. Agents inside a run can work at the same time, so the whole job can complete sooner than one agent taking each claim in turn.

In the Python SDK, the studio passes this argument to `client.beta.agents.create`:

```python
multiagent={"type": "multiagent_20261001", "workflows": {"type": "enabled"}}
```

Amazon Bedrock does not offer the `multiagent_20261001` type.